**Q: EFS ZDR storage: which services, and who pays?**

For Anthropic's Enterprise Frontier Safeguards zero data retention (EFS ZDR), the storage owner can use Amazon S3 or Google Cloud Storage in its own account. This holds for both management options, so the owner may be the company building on Claude or that company's customer. The storage owner's cloud provider bills it as usual, and the charges cover storage, reads, writes, key operations, and any network transfer.